"Who is actually on our account right now?" The director of a literacy nonprofit asks this before a board meeting, and Tomás, the volunteer who looks after its software, realizes his spreadsheet of names is months out of date. He wants the current membership from Anthropic rather than from memory.

Anthropic's organization API has an endpoint for this, called List Users. It lists the organization's members, and it is called like this:

```
GET /v1/organizations/users
```

The path stops at `users` and carries no user ID, which suits a question about the whole membership. The other three Users endpoints, Get User, Update User and Remove User, add `/{user_id}` to that path and act on one member. Tomás sends the `GET` request to the shorter path and uses the list of members to answer the director.